800 versus 6 was the head-to-head result in Anthropic's controlled study of 1,053 paid testers, published in August 2026. The classifier stopped 800 dangerous commands that a person had approved, and people stopped just 6 that the classifier let through. In total, humans caught 143 of 1,053 (13.6%), against 937 of 1,053 (89%) for the same commands under automated review. The automated system being compared with human approval was auto mode in Claude Code.